**Using `user.message` to clear open workflow runs**

A `user.message` event can ask the agent in a Claude Managed Agents session (beta) to stop its workflow runs, and that is one of two ways to unblock an agent update. The other is to wait until every run has ended. Either step is needed because an update to `tools` or `mcp_servers` returns a 400 error as long as a run is open. A paused run counts as open just as an executing one does, and the error occurs even if the session's status is `idle`.